**What the analyzer subagent returns**

The analyzer subagent hands back two things in an eval hill-climbing round on a Claude-powered app: a proposed change and a short rationale that cites the specific traces motivating it. The rationale is saved to `vN/change.md`. To get there, the analyzer scans train scores to pick transcripts and reads however it likes. Options include sorting by the target metric, diffing low scorers against high scorers, correlating across metrics, and spotting cases stuck flat across rounds.